Requests billed to your own organization worked while your Linked billing app was unpublished, then began failing after you published it. In the Claude Platform OAuth beta, this happens if Anthropic has limited your organization to billing customers. Under that limit, a link to the app's owning organization is valid only while the status is **Testing**. The error returned for requests billed through the link afterward is `linked_billing_required`.